Ad hoc tweaks have not dented the Claude API bill of a car-rental damage-report writer, and its developer wants a process with a defined start and finish. The claude-api skill provides one:

```
/claude-api cost-optimize
```

The command executes ordered steps across request shape, caching, loop structure, output, batching, effort and model. Step 0 establishes the scope, the quality bar and the baseline cost per task. Step 3 is the validation loop, which confirms that a saving holds for this project. Step 4 ends the run with two deliverables: the cost profile and the changes.

Order matters within the run. Levers that keep output quality intact, such as caching, go first, and tradeoffs such as effort and model choice go last. The workflow is interactive by design, so the developer should expect questions when context is missing or a step would spend real money.